A regional newspaper's developer lists the credentials in a Claude Tag Bundle and finds the photo-archive login present, of a supported `basic` type, with no unusual settings. Still, Claude isn't able to use it, and a request to update it comes back as `400` with `credential_read_only`.

One cause explains both. The Claude Tag API (beta, Claude Enterprise organizations only) treats a credential as read-only when Claude can't use it because it's waiting for approval or isn't enabled in claude.ai. While that holds, its `read_only` field is `true`, and the API can read the credential but not update or delete it.

The place to look is claude.ai: the developer checks there whether the photo-archive credential is awaiting approval or isn't enabled. Any edit or deletion of a read-only credential is also done by people in claude.ai rather than through the API.